**Will lower effort shorten Claude Opus 5's answers?**

*Claude Opus 5 writes much longer replies than my support widget has room for. I figured turning down the effort setting would trim them, but the length hasn't come down consistently. What am I missing?*

Lowering the effort setting is the wrong lever for this. On Claude Opus 5, default user-facing responses can run long, and reducing effort doesn't reliably make them shorter. The fix is to prompt explicitly for conciseness: tell the model in plain words that you want brief replies.

This makes Claude Opus 5 an exception to the general pattern, since Claude's latest models are typically more concise than previous ones. The Claude Opus 5 prompting guide includes a sample instruction under "Response length and verbosity."